**Our usage audit doesn't reconcile on long conversations**

*Q: Logged token totals from the Claude Messages API match expectations for short chats but come up low on long ones. We use the threshold compaction beta and log the top-level usage fields.*

Those fields are the cause. With `compact-2026-01-12` enabled, `usage.input_tokens` and `usage.output_tokens` total only the non-compaction iterations. A request that writes a summary can look like this:

```json
{
  "usage": {
    "input_tokens": 23000,
    "output_tokens": 1000,
    "iterations": [
      { "type": "compaction", "input_tokens": 180000, "output_tokens": 3500 },
      { "type": "message", "input_tokens": 23000, "output_tokens": 1000 }
    ]
  }
}
```

Your log records 23,000 and 1,000, while the request consumed and was billed for 203,000 input and 4,500 output tokens. For audits and cost tracking, add up all entries of `usage.iterations`.